**Q: Our RFC 9728 document lists two authorization servers as primary and fallback. Will Claude for M365 try the second one?**

No. The Claude Office add-in, when deployed on a third-party platform, reads the first entry of `authorization_servers` and ignores the rest, so put the server you want users to sign in with first.

Check the `resource` value in that protected-resource metadata as well. The add-in uses the metadata only when `resource` is on the MCP server's own origin, and only when it points at the server's path or a parent of that path. For a connector at `https://mcp.example.com/mcp`, a `resource` on a different host doesn't qualify.